**Q: I've compiled my Rust MCP server on a Mac. What exactly do I put in Claude for Desktop's config so it runs the thing?**

Give the server a name under the `mcpServers` key of `claude_desktop_config.json` and set `command` to the binary's absolute path. The same form works on macOS and Linux. For the Model Context Protocol (MCP) tutorial's weather server, built with `cargo build --release`, it is:

```json
{
  "mcpServers": {
    "weather": {
      "command": "/ABSOLUTE/PATH/TO/PARENT/FOLDER/weather/target/release/weather"
    }
  }
}
```

This entry tells Claude for Desktop two things: there is an MCP server named "weather", and it is launched by running the compiled binary at that path. Swap the placeholder folders for your real ones, then save the file and restart Claude for Desktop.